The Claude Messages API accepts `search_result` blocks, the content blocks that let Claude cite a developer's documents, in two positions. A block can sit inside a tool result that answers one of Claude's tool calls, or it can appear directly in the content of a user message. Placement rules differ by product: Managed Agents takes these blocks only in tool results.